The `list` and `delete` methods of `client.beta().organization().webhooks()` list and remove organization webhook endpoints in the Anthropic Rust SDK. Both are in the beta namespace. `list(WebhookListParams)` calls `GET /v1/organizations/webhooks`, and awaiting it returns `Page<BetaOrganizationWebhookEndpoint>`. `delete(WebhookDeleteParams)` calls `DELETE /v1/organizations/webhooks/{webhook_endpoint_id}` for one endpoint and returns `BetaDeletedOrganizationWebhookEndpoint`.

```rust
// params: WebhookListParams
client.beta().organization().webhooks().list(params).await
// returns Page<BetaOrganizationWebhookEndpoint>
```